Asking Claude dozens of separate questions about the same product handbook calls for a way to reuse the PDF without including its data in each request. Very large PDFs raise a similar need to keep payloads small. Both cases are met by uploading the document a single time and citing its identifier afterward, on platforms that support this source kind. The upload goes through the Files API, and the identifier is the `file_id`.